**Q: I'd love for Claude Desktop to dig through my work email and calendar. We use Claude for Government. How do I hook that up, and will it check with me before each search?**

This works if your organization has set up Microsoft 365. Open **Plugins** in the sidebar (Customize in earlier versions), select the button next to Microsoft 365, and sign in with your Microsoft work account.

Once connected, Claude can search your mail, calendar, and files, and it can read your chats in Teams. Its reach is limited to what you can already open yourself.

Don't expect a prompt each time. Claude can search Microsoft 365 without asking you first. That differs from web search, where by default Claude asks before every search.